**Q: I have to explain to a non-technical manager what kind of technology sits underneath Claude. What's an accurate short version?**

Tell them that Claude, Anthropic's AI assistant for life and work, is based on a large language model, or LLM. An LLM is an AI language model with many parameters that was trained on vast amounts of text data. Such models can generate human-like text, answer questions, summarize information, and more. Then add one detail so the picture is complete: Claude's LLM received further training. It was fine-tuned, meaning trained further on additional data, and it was trained with RLHF (reinforcement learning from human feedback), a technique for making a model behave consistently with human preferences.